**Run fast first, fall back at standard speed in Python**

The goal is to call Claude Opus 5.5 in fast mode and, on a refusal, have Claude Opus 4.8 take the request at standard speed. In the Anthropic Python SDK, the request sets `speed="fast"` and the fallback entry sets `"speed": None`. The entry goes into `BetaRefusalFallbackMiddleware`, passed to the client through `middleware`. Reading `response.model` afterward identifies the model that handled the call.

```python
from anthropic import Anthropic, BetaRefusalFallbackMiddleware

fallback = BetaRefusalFallbackMiddleware([{"model": "claude-opus-4-8", "speed": None}])
client = Anthropic(middleware=[fallback])

response = client.beta.messages.create(
    model="claude-opus-5-5",
    max_tokens=1024,
    speed="fast",
    messages=[{"role": "user", "content": "Explain SQL injection defenses."}],
)
print(response.model)
```